**I have recovery code from before we adopted Resumable Messages, written from each feature's own guidance on stops. Can I leave it as is?**

Only for requests that don't use the feature. Once a Claude API request enables the Resumable Messages beta (header `resumption-2026-10-08`), the Resumable Messages troubleshooting fixes take precedence: they replace whatever steps another feature's guidance gives for the same stop.

In practice, branch your recovery code on whether the request enabled Resumable Messages. When it did, apply that feature's fixes. For example, resend a resuming request with the same resumption token after a 429 or 5xx error. For an unfinished turn with no usable token, retry an earlier resuming request, start again, or ask Claude to continue.